**Bigin by Zoho CRM as a Claude Connector**

Bigin by Zoho CRM appears in the Claude marketplace as a connector, an integration that a user can add to Claude. Its listing names small businesses as the intended audience and sums up the purpose in one line: "Simplify sales and customer management for small businesses."

CRM stands for customer relationship management, the work of keeping track of a business's customers and its dealings with them. According to the listing, the Zoho Bigin connector lets users manage their sales pipeline and their customer relationships directly through AI. A sales pipeline is the set of deals in progress, arranged by the stage each has reached. The listing also says that the connector supports day-to-day sales and CRM workflows through natural language, so requests are phrased in ordinary words.

Four kinds of things are named as objects that the connector can help manage:

- contacts
- companies
- deals
- pipelines

Work on customer data runs in two directions. On the writing side, the listing says the connector can help create customer records and update existing ones. On the reading side, it can help retrieve customer records and can help search for and retrieve customer information. The listing therefore presents the connector as covering both looking up what is already stored about a customer and adding to or changing it.